A delivery-dispatch service written in Go asks Claude to interpret drivers' free-text notes. The on-call engineer wants those calls to appear as steps within each dispatch request's timeline.

OpenTelemetry tracing with the Anthropic Go SDK does this: the SDK can emit a span, a record of one operation, per request, viewable nested in the service's own traces. Fetch the latest SDK, noting the `/v2` in the module path:

```bash
go get github.com/anthropics/anthropic-sdk-go/v2@latest
```

When the service doesn't use the OpenTelemetry SDK yet, add it together with the `stdouttrace` console exporter, which prints spans:

```bash
go get go.opentelemetry.io/otel/sdk go.opentelemetry.io/otel/exporters/stdout/stdouttrace
```

If the OpenTelemetry SDK is already part of the service, the second command is unnecessary. The Anthropic Go SDK uses whichever tracer provider (the object that creates spans) the application registers, so the dispatch code's Claude calls need no edits.